For an MCP app widget to be styled correctly in chat, its CSS belongs in an inline `<style>` tag and its text should use system fonts such as `font: 14px system-ui`. The `build-mcp-app` skill of Anthropic's `mcp-server-dev` plugin gives this advice because external stylesheets and fonts fail to load in the widget's iframe. Its Content-Security-Policy stops the stylesheets through the `style-src` restriction and the fonts through `font-src`.